Following a branch closure, a credit union has a pile of lines that belong to nobody. Owen, its infrastructure lead, plans to discard some and update the ones kept for a particular location. The Zoom Phone API has two operations for unassigned phone numbers, both under the Phone Numbers tag.

```
DELETE https://api.zoom.us/v2/phone/numbers
PATCH  https://api.zoom.us/v2/phone/numbers/sites/{siteId}
```

The DELETE call is `deleteUnassignedPhoneNumbers`. It deletes unassigned phone numbers and uses the collection path, with no number ID in it. The PATCH call is `updateSiteForUnassignedPhoneNumbers`, which updates a site's unassigned phone numbers and takes the `siteId` in its path. Owen finds both in the Zoom Phone reference of the Zoom plugin in Anthropic's knowledge-work-plugins repository, which says to check Zoom's API Hub operation page for the exact scopes before implementation.